**The async_tools setting in Claude Managed Agents**

`async_tools` is the setting that turns on async tools for a Claude Managed Agents session. A developer sets it when creating the session:

```json
"async_tools": {"type": "enabled"}
```

Turning it on is how a developer starts using MCP Tasks, the beta feature announced on December 9, 2026 that lets an MCP server run a long call as a background job for up to 24 hours.